**`claude --plugin-dir ... plugin details`**

Combining `--plugin-dir` with `plugin details` shows what Claude Code finds in a plugin you haven't installed. Clone the repository that holds the plugin's directory, then run this in your shell:

```bash
claude --plugin-dir <plugin directory> plugin details <plugin name>
```

The command reads the plugin's files without starting a session. Its output is a `Component inventory` that lists the plugin's skills and commands, agents, hooks with each hook's event, and MCP and LSP servers.